A hiking-trail app runs a nightly conditions digest: a lead agent writes it and delegates weather lookups to a helper. The developer is clearing out old agents and wonders whether it matters which of the two gets archived.

It matters a great deal. The digest is a scheduled deployment in Claude Managed Agents, an agent started on a cron schedule (beta header `managed-agents-2026-04-01`), and the helper is a subagent.

| Archived | When the effect appears | Run record | Deployment ends up |
|---|---|---|---|
| Subagent | Next trigger | Failed run with `agent_archived_error` | Paused |
| The deployment's own agent | Same operation | None | Archived |

A paused deployment is recoverable: remove or replace the subagent, move the deployment to the agent's latest version, and unpause. An archived deployment is terminal. It can't be modified, and it creates no further sessions.